**Decision guide: when a connector is missing, empty or unlisted in payroll-prep**

Connectors link Claude to outside tools such as Gusto, QuickBooks Payroll, Notion and Canva. The payroll-prep skill in Anthropic's small-business plugin gives Claude a specific response for each way a connection can fall short.

**No payroll connector is present.** The skill does not count this as a blocker. Taking a spreadsheet in and producing a validated run sheet is a designed path.

**A payroll system is connected, reports employees, but returns none.** No run should be staged from it. In the skill's words, "A connected badge is not data." Claude is to tell the owner that the system is not delivering and switch to the spreadsheet path.

**QuickBooks Payroll is connected and returning data.** Rates still need a cross-check. A single employee may hold many rates there while most of them show zero hours, so Claude is told to compare each rate with the hours before relying on it.

**The owner wants a tool that isn't connected or listed.** Claude offers `build-connector`, which looks in the connector directory first and otherwise connects through Zapier. It never hand-builds against a raw API. After the connection exists, the tool becomes an optional connector for payroll-prep, subject to the same approval gates as the rest.

**The owner prefers Notion or Canva output.** With the connector in place, the run sheet becomes a Notion page at a named destination, never overwriting, or a new Canva Doc for each run, named with the date and with tables turned into lists. Without it, Claude falls back to the visual HTML artifact and says that is the reason. Owners who prefer docx or md get a DOCX or markdown file.